**Prompt caching on Claude Models on Google Cloud (Anthropic managed)**

Prompt caching is one of the Messages API features available on Claude Models on Google Cloud (Anthropic managed), the Claude API that Anthropic runs and that you reach through a Google Cloud project. It offers two cache durations: 5 minutes, which is the default, and 1 hour. Automatic caching and explicit cache breakpoints are both supported, and cache diagnostics are available. To see which models support prompt caching, check the **Availability** section of the feature's page.